`mcpScheduledTaskApprovalLifetimeDays` (Claude Desktop on 3P, 2.7032.0 or later) governs standing MCP tool approvals on scheduled tasks according to its value:

* **Unset, the default:** approvals never expire, but they are offered and used only while `mcpPersistentAlwaysAllowEnabled` is `true`. An empty value counts as unset.
* **`1` to `3650`:** each approval lasts that many days, and the prompt offers it even while `mcpPersistentAlwaysAllowEnabled` is `false`.
* **`0`:** the prompt omits the option, and stored approvals aren't used. Any value that isn't a whole number from `0` to `3650` is treated as `0`.